Kwame has packaged a plugin for his analytics service and is about to submit it to Anthropic's directory. The plugin's configuration already points at the remote MCP server he runs, so he figures the server rides along and a single submission finishes the job.

He should submit the server too. The directory, which people browse inside Claude, takes two kinds of listing: a plugin bundle, which is a plugin folder from GitHub, and an MCP connector, which is one remote MCP server identified by its URL. Anyone who has a remote MCP server should always submit it as an MCP connector, and a reference inside a plugin doesn't replace that. The separate submission gives Kwame's organization the connector's listing, its dashboard, and the option to pair it with the plugin. In the developer portal at claude.ai/directory/manage he selects **Submit new** and chooses **MCP connector**.